The cold-start-interview skill of the ip-legal plugin (anthropics/claude-for-legal) writes its jurisdiction answers to two places in the practice profile, the document about the user's practice that the interview produces. The jurisdiction answers are recorded in `## IP practice profile` under `Registered in:`. The geography of enforcement, meaning where the user asserts their rights, is noted in `## Enforcement posture`.